For months a materials-science lab ran its literature-review agent in a self-hosted Claude Managed Agents environment. After a move to a cloud environment with `limited` networking, journal pages stopped loading. Turning on `allow_package_managers` and `allow_mcp_servers` made no difference.

The list that matters is `allowed_hosts`. On October 7, 2026, cloud environments with `limited` networking began applying it to the `web_search` and `web_fetch` tools. Self-hosted environments and `unrestricted` networking did not limit those tools, which explains why the old setup worked. The two `allow_` settings add no hosts for web search or web fetch.

The lab adds each journal's host to `allowed_hosts`. One side effect deserves a check first: a host added there is also opened to the sandbox, so the entry grants more than web tool access.